Five AI agents working in the background was how one senior engineering leader summed up his personal way of working, and he said that interacting with them differed greatly from his way of working a year or two before. The leader was Spotify's Niklas Gustavsson, the company's Chief Architect and VP of Engineering. He gave the number in Office Hours, the interview series in which Anthropic's Boris Cherny talks with technical leaders about what is changing for their teams.